Before a pitch to a skincare client, a freelance copywriter wants examples of ads built around a company's origin story. She also wants to see which of a rival brand's short videos have worked, and what people search for on the topic.

The AdWhispr Ads plugin for Claude has three research features that match these needs. First, it searches ads semantically by concept, which means by meaning, using ideas such as "social proof" or "founder story". Second, it pulls a brand's TikTok ads with, as its listing puts it, the proven winners first. Third, it gets real Google Keyword Planner data for any topic. The copywriter could search for "founder story" ads, review the rival's TikTok ads starting from the winners, and request Keyword Planner data for skincare, all through Claude.